**A Kustomize install with a custom name meets Helm-only steps**

Consider a team that deploys its Claude Enterprise MCP tunnel with Kustomize under a name of its own, and reaches a step written for Helm alone. Two default rules settle the matter, unless the step says otherwise. Where no instructions exist for their tool, users of `kubectl apply`, Kustomize or Argo CD do what the Helm instructions say. And wherever a step or command shows `mcp-tunnel`, on that page or a linked one, the team writes its own install name. The values file that Helm commands expect is `values.yaml`.